**My UI treats a missing `fast_mode_state` as "fast mode unavailable" and then guesses why. Is there a better way?**

There is on Claude Code v2.1.219 or later. In those versions, the `SDKControlInitializeResponse` that the TypeScript Agent SDK returns from `initializationResult()` always includes `fast_mode_state`, with a value of `"off"`, `"cooldown"` or `"on"`. When something blocks fast mode, `fast_mode_disabled_reason` arrives next to it with a reason code, so your UI can explain the block without working out availability itself.

Your current logic matches the behavior before v2.1.219. Those versions left `fast_mode_state` out when fast mode wasn't available and never supplied a reason.